*Measured and decided* marks a report entry for a preserved-thinking break on the Claude API that has no append-only form, meaning no natural way to make the change without altering what was already sent. Such breaks invalidate thinking blocks on models like Claude Mythos 5.2 and Sonnet 5.5+. The entry states the `prefix_mismatch_behavior` value chosen, `"error"` or `"drop_block"`, and what keeping the shape costs. Background compaction without the `compact-2026-09-04` beta is a typical case. Writing it down keeps the next person from arguing the question again.